A deal team that wants to know what stands between it and closing needs the days left until the target close, a count of items done, in progress and not started out of the total, and a sorted list. Anthropic's claude-for-legal corporate-legal plugin sorts that list four ways: 🔴 Blocking and at risk; 🟡 Blocking, on track; ✅ Complete; and Not blocking, which covers post-closing and informational items. All of this appears in the "Closing Checklist Status" report, generated by Mode 4 ("What's blocking") of the closing-checklist skill.